**Q: What order did Outtake do things in when building its Recon Agent?**

Outtake built the Recon Agent, its autonomous cyber investigator on Claude, in roughly four stages, according to Anthropic's July 2026 article:

1. Become the expert first: engineers ran real cyber investigations themselves.
2. Prototype in Claude Code.
3. Graduate to a production-grade harness, which for Outtake was the Claude Agent SDK. A harness is a supportive environment of memory, tools, skills, and guardrails.
4. Build a tight iteration loop driven by evals, meaning evaluations of the agent on test scenarios.

Each stage was about understanding what a good investigation looked like, then progressively handing that judgment to the agent.